A backend developer keeps his team's coding conventions in a repository's `CLAUDE.md` file. Hoping Claude in Slack would pull the file in, he put this line in the channel's guidance:

```
{{include:CLAUDE.md}}
```

Nothing was expanded. The custom instructions field in Claude Tag is plain text, inserted as written. It has no include or template syntax, so `{{include:...}}` is passed through literally and Claude receives those characters rather than the file's contents.

The working route goes through the repository. First the repository has to be granted to Claude, and then the developer names it in his request. Its `CLAUDE.md` loads after the clone completes. He can remove the include line and keep the field for guidance written out in full.